**Design note: why an async-tool agent on message threads keeps its own transcript**

Message threads, a beta of the Claude Messages API (`message-threads-2026-08-12`), store a conversation server-side so continue requests carry only new messages. An agent using async tools, whose calls may still be running while the conversation proceeds, still needs its own record, for three reasons.

*Changing an earlier message.* Async tool handling sometimes leaves a response out and then changes the `user` message sent last. Threads are append-only, so no later request can modify what came before. The agent edits its local copy and replays the conversation in a new thread.

*Compaction during a running call.* Suppose the thread sends the `compact_20260112` edit, in the single form allowed on a thread. When a `compaction` block arrives while an async call is still running, the next request goes out without `thread` but keeps the edit. It contains the full conversation: the messages preceding the block, followed by the block itself. The agent stays threadless until a later `compaction` block both has a summary and has no call running at it. That block, by itself, seeds the next thread.

*Failures in the SDK's thread helper.* The helper replays faithfully, resending a running result (for a call in progress) or a late result (delivered after the call finishes) just as it was first sent. It does not retain the input of a call that fails before a response starts, whether from an API error or otherwise. Those messages are discarded, so the agent holds on to them and submits them again.